Jonas tried his new "edit for clarity" skill in the same conversation where he built it, and the edit looked excellent. A colleague pointed out that Claude could still see his own rewrite and the agreed rules there, so the result said little about the skill itself.

A fair test isolates the skill, which is the set of written instructions Claude opens when a job matches it. Jonas starts a new chat, so that Claude can't see his earlier work or the rules and only the skill carries over. If memory is on, he turns it off for this chat only, before sending his first message; the Help Center explains how. The chat should be empty. He then supplies a different paragraph with the trigger phrase:

```
Here is a poorly written paragraph. Edit it for clarity.
[a second paragraph]
```